**Q: Which derived metrics does the S&P Global tear-sheet skill compute?**

The tear-sheet skill, in the S&P Global plugin of the anthropics/financial-services repository, lists five groups for its Step 3b calculation pass:

- **Margins:** Gross Margin %, EBITDA Margin %, FCF Margin % and Operating Margin %.
- **Growth rates:** year-over-year (YoY) growth in revenue, in segment revenue and in EPS.
- **Efficiency ratios:** FCF Conversion, defined as FCF/EBITDA, plus R&D as % of Revenue and Capex as % of Revenue.
- **Capital structure:** Net Debt, defined as Total Debt − Cash & Equivalents, and Net Debt / EBITDA.
- **Segment mix:** each segment's revenue as a % of consolidated total revenue, with consolidated revenue as the denominator.